**Where to send a request for a new Workspace on Anthropic-managed Google Cloud**

An administrator who uses Claude through Google Cloud (Anthropic managed) and wants a new Workspace sends a POST request to the following URL, with the Google Cloud project filled in from a shell variable:

```
https://claude.googleapis.com/v1/projects/$ANTHROPIC_GOOGLE_CLOUD_PROJECT/locations/global/claudeOrganization/invoke/v1/organizations/workspaces
```

The tail of that address, `/v1/organizations/workspaces`, identifies the operation being called. It is the Claude API's Create Workspace endpoint, written in its general form as `POST /v1/organizations/workspaces`.